On a train with patchy signal, a data analyst named Oluwaseun notices that his phone shows the same conversation as his office computer, even after the office network dropped briefly. He wonders what left the computer to make that possible.

He is using Claude Code Remote Control, which links the Claude app or claude.ai/code to a local session. While Remote Control is connected, the session transcript is stored on Anthropic servers. It includes his messages, Claude's responses, and tool activity. That stored transcript keeps the conversation in sync across his devices and lets the session reconnect after a network drop. Stored transcripts are retained under the Data usage policy.

Execution and filesystem access stay on his machine, so the computer must stay on with the `claude` process running. Remote Control is offered on Pro, Max, Ultra, Team, and Enterprise plans.